**How close can my app look to an Anthropic product?**

*We avoid the banned names in our Claude Managed Agents integration. Marketing now wants the app presented so that users feel they're in an official Anthropic tool. They say only Claude Code and Claude Cowork are off limits. True?*

No, the rule reaches further than those two. A product built on Claude Managed Agents (beta) should maintain its own branding and should not appear to be Claude Code, Claude Cowork, or any other Anthropic product. Presenting the app as an official Anthropic tool conflicts with that, whichever names you avoid. You can still say that Claude is involved through an allowed form, such as "Claude Agent" or, with an existing agent name, "{YourAgentName} Powered by Claude". Keep the app recognizably yours.